**Big dataset job stopped partway: start over or carry on?**

*First week with Agent Skills. I asked Claude to generate and process a large sample dataset, and the reply ended early with a stop reason I hadn't seen, `pause_turn`. Should I rerun my prompt from scratch?*

Carry on from where it stopped. Agent Skills might perform operations that take multiple requests, and a `stop_reason` of `pause_turn` on a Messages API response says the API paused such a long-running Skill operation. Pass the response back as-is in a later request so that Claude can continue its turn.

That later request also needs the response's container ID, which identifies the code execution environment the Skill was using. Put it in the `container` object alongside your `skills`. Leave it out and the request gets a new container, so files from earlier in the turn are lost.